**Writing a test for my Claude Sonnet 5.5 tool loop. Safe to assert that each response after a `tool_result` opens with a thinking block?**

No, that assertion would be unreliable. Interleaved thinking lets Claude reason between tool calls, but it is part of adaptive thinking, so Claude Sonnet 5.5 judges which results deserve another round. Where the following call is obvious, it frequently makes that call without thinking first. A response after a tool result can start with thinking, and it can also go straight to a `tool_use` block.

Write the Python handling so thinking is optional:

```python
for block in response.content:
    match block.type:
        case "thinking" if block.thinking:
            print(f"Thinking: {block.thinking}")
        case "tool_use":
            print(f"Tool call: {block.name}")
        case "text":
            print(block.text)
```

Here `response` is the Messages API result, requested with `display` set to `"summarized"`.